# Design note: the coverage boundary of an EFS workspace

This note records which data Enterprise Frontier Safeguards (EFS, in beta) covers once a workspace is configured for it. EFS is Anthropic's Zero Data Retention (ZDR) arrangement based on customer-owned storage, for eligible organizations.

**Inside the boundary.** Messages API requests made in the EFS workspace are covered, whichever model they target.

**Outside the boundary.** Data that a Claude Platform feature stores for its own operation is not covered. This holds even when the feature is used as part of a Messages API request. Examples include:

- code execution containers
- Files API uploads
- Batch API results
- Claude Managed Agents sessions

**Managed Agents.** Support is partial. Some EFS workspaces can run sessions, but no session qualifies for ZDR. Anthropic stores the data of every session, prompts and responses included, and EFS does not reach that data.

**Batches.** Support is partial here too. Certain organizations cannot use the Batch API in an EFS workspace. For those that can, a batch falls outside ZDR, with Anthropic keeping its prompts and responses outside the customer's bucket for as long as 29 days.

**Time boundary.** EFS does not reach backward. Traffic sent before the setup took effect is unaffected, and earlier data sits where it was first written until its expiry.

**Prohibited data.** Protected health information (PHI) must stay out of EFS workspaces. EFS is not a HIPAA-eligible service, and the organization's Business Associate Agreement (BAA) does not extend to it.